A person who is handed a copy of a GPL-covered work holds a license that comes from the original licensors, and it arises automatically on every conveyance. It allows running, modifying and propagating the work, subject to the License's terms. Whoever passed the work along is not responsible for making third parties comply. These rules open section 10, "Automatic Licensing of Downstream Recipients," of the GNU General Public License v3.0, whose text accompanies the FFmpeg 7.0.2 entry in the THIRD_PARTY_NOTICES.md file of anthropics/skills.